**Worked example: one dashboard for a Claude Platform organization**

An engineering manager at a company that uses the Claude Platform, and has no Claude Enterprise organization, asks for a dashboard with two panels. The first should show how the team works with Claude Code, and the second should show what the whole organization spends on tokens. A developer has to map each panel to an Anthropic API.

The first panel is product analytics, meaning data about how people use a Claude product. Its data comes from the Claude Code Analytics API, which tracks sessions, code changes, and tool usage in Claude Code. The daily per-user metrics include sessions, lines of code, commits, pull requests, tool acceptance, and estimated cost by model. Because this API is part of the Admin API, the developer asks an organization admin for a Console Admin API key. That key begins with `sk-ant-admin01-` and is created on the Admin keys page in the Claude Console.

For the second panel, the developer considers reusing the estimated cost figures from the first. Those figures are Claude Code metrics, while the manager asked about the organization's token usage and costs. The Usage and Cost Analytics API is built for that question and is the one to pick over the product analytics APIs whenever tokens and spending are the subject. It serves Claude Console organizations such as this one, and Claude Enterprise organizations too.

The developer rules out the Claude Enterprise Analytics API. Its endpoints cover engagement, adoption, and cost data for Claude Enterprise organizations, and a Console Admin API key cannot call it in any case.